**VPC Service Controls and Claude Tag's BigQuery queries**

A VPC Service Controls perimeter around the Google Cloud project that holds the BigQuery data blocks queries from the Claude Tag BigQuery connector. They fail with this message:

```text
Request is prohibited by organization's policy
```

The error details include a `vpcServiceControlsUniqueIdentifier`. To let the queries through, add an ingress rule to the perimeter that admits the service account created for Claude.